**Code review: a `write_file` handler that trusts its input**

The change under review runs tool calls from a Claude API streaming loop written with the Anthropic Python SDK. Its `write_file` tool uses eager input streaming (`"eager_input_streaming": True`, inputs stream as generated). `run_tool` is the application's own dispatcher.

```python
for block in tool_uses:
    output = run_tool(block.name, block.input)
    messages.append({"role": "user", "content": output})
```

**Comment 1: no validation.** Under eager streaming the SDK's tolerant parser may return a truncated or mistyped object without any exception, for example where a string holds an unescaped quote. Confirm that the input is a `dict` and that `path` and `contents` are strings. If not, skip the tool and answer with an error result keyed `INVALID_JSON`.

**Comment 2: the path is untrusted.** A string can satisfy the schema and still point outside the project. Resolve it against the root and reject escapes through `..`, absolute paths or symlinks.

**Comment 3: the history is malformed.** Append the assistant turn first, then a single user turn with one `tool_result` per `tool_use` block, each carrying `tool_use_id` equal to `block.id`.

```python
ROOT = Path.cwd().resolve()

tool_results = []
for block in tool_uses:
    args = block.input
    if not (isinstance(args, dict) and isinstance(args.get("path"), str)
            and isinstance(args.get("contents"), str)):
        tool_results.append({"type": "tool_result", "tool_use_id": block.id, "is_error": True,
                             "content": json.dumps({"INVALID_JSON": json.dumps(args)})})
        continue
    target = (ROOT / args["path"]).resolve()
    if not target.is_relative_to(ROOT):
        tool_results.append({"type": "tool_result", "tool_use_id": block.id, "is_error": True,
                             "content": "path escapes the project root"})
        continue
    tool_results.append({"type": "tool_result", "tool_use_id": block.id,
                         "content": run_tool(block.name, {**args, "path": str(target)})})
messages.append({"role": "assistant", "content": response.content})
messages.append({"role": "user", "content": tool_results})
```

The revised version needs `import json` and `from pathlib import Path`. It hands the tool the resolved `str(target)` rather than the original string, and rejected calls get a result too.